**The Activity Feed shows `claude_chat_viewed` for this chat yesterday, but the Compliance API says `Chat conversation not found`. How do both hold?**

You've already done the first diagnostic step, which is matching the chat ID to a recent `claude_chat_created` or `claude_chat_viewed` activity. A recent activity plus a failing read leaves two explanations. The chat may have been hard-deleted, either by a Compliance API call or by retention-policy expiry. Or it may belong to an organization outside your key's scope.

A user deleting the chat in claude.ai doesn't explain this 404, since such chats remain readable with `deleted_at` populated. The lack of a `claude_chat_deleted` activity doesn't exclude retention either, because a retention-policy deletion records none.